Fifteen seconds is the limit for a new MCP App view, one rendered instance of the app's UI, to take over from a view that is full screen in Claude. The clock begins when Claude starts loading the new view, and both the read of its `ui://` resource and the load itself count. Missing the limit puts the new view in the conversation, behind the full-screen one. The new view must support `fullscreen`, and the signal due within the limit is `ui/notifications/initialized`, which the view's script sends by calling `app.connect()` on its MCP Apps SDK `App` instance.